**Review notes on a draft help-desk runbook for Claude Tag in Slack**

**Draft line 1:** "If `@Claude connect` is refused, have the Claude Owner send it."

Change this. The refusal reads "Only Slack workspace admins (or Enterprise Grid org admins) can link this workspace to a Claude organization", and it means Slack reports that the sender lacks the workspace admin role, so no pairing code was issued. The Claude Owner role doesn't satisfy that check. Send the request to a Slack workspace admin, or to a Grid organization admin on Enterprise Grid.

**Draft line 2:** "The `users:read` error means a guest joined the channel."

The message says Claude couldn't perform the check at all: "Claude can't check this channel for guests because it's missing the required Slack permission (users:read)". It appears when **How should Claude work in channels with guests** is **Restrict** or **Channel only** for the channel's scope. Those values make Claude check for guests before replying, and this install of the Claude Slack app predates the permission the check needs.

**Draft line 3:** "Match tickets on that exact sentence."

Exact matching misses a case. When the failure occurs while Claude is posting a message instead of replying, Claude words the problem itself. The underlying error it relays is "message not delivered: Claude can't check this channel for guests because the Slack app is missing a permission (users:read); a workspace admin must reinstall Claude to grant it."

**Draft line 4:** "Uninstall Claude, then add it back."

Remove the uninstall. A Slack workspace admin re-approves the app from Claude for Slack (claude.com/claude-for-slack), which installs over the existing app. Add a verification step: a mention in the affected channel should get a reply rather than the permission message.